Prompt caching on Claude Fable 5.2 begins at 512 tokens, which is half of the 1,024-token minimum on Claude Opus 4.8. The minimum is the shortest prompt length that can be cached. Prompts that fell under 1,024 tokens and so couldn't be cached on Claude Opus 4.8 can create cache entries on `claude-fable-5-2` if they have 512 tokens or more, and no code change is required. Review prompts near the minimum as part of the migration.